Only usage credits are reflected in the analytics reports of some Claude organizations, and an analyst reading the totals needs to know whether that restriction is in force. It covers both the token report at `/v1/organizations/analytics/usage` and the cost report at `/v1/organizations/analytics/cost`, the two endpoints of the Usage and Cost Analytics API. The condition that triggers it is a Claude Enterprise plan that is seat-based.